**Support reply: which Google Cloud offering runs a domain-restricted agent?**

Thanks for writing in about your astronomy tutoring app. You asked whether a Claude Managed Agents agent can be kept to a short list of observatory sites on Google Cloud. The answer depends on which of the two Google Cloud offerings you use.

**Claude Models on Google Cloud (Anthropic managed).** Support for web domain restrictions here equals that of the Claude API and Claude Platform on AWS. The Messages API is Available, and Managed Agents is in Beta with the `managed-agents-2026-04-01` header. These three platforms are the places where you can restrict domains through Managed Agents.

**Claude Models on Google Cloud (Google managed).** This offering lines up with Microsoft Foundry. The Messages API is the only API listed for the feature on either one.

You mentioned that your project is on the Google managed offering, so the listed route for you is the Messages API. Put the restriction in the request itself: give the `web_search` or `web_fetch` tool an `allowed_domains` field naming the only hosts it may reach, or a `blocked_domains` field naming hosts it must never reach. For your app, the field on the tool would look like this:

```json
"allowed_domains": ["observatory.example.com"]
```

This usage is Available, with no required beta header listed.

You also wondered whether picking another Claude model would bring Managed Agents into reach. The model is not what decides it. Every API and platform combination listed for domain restrictions supports all models, so the platform is the variable to look at. If the app has to use Managed Agents and stay on Google Cloud, the Anthropic managed offering is the one that lists it.